In a bicycle shop's custom-build configurator, a lead agent talks through the build while a helper looks up compatible parts. The developer planned two workarounds: pasting the helper's instructions into every request, and saving its past replies to replay when the customer later swaps the wheelset.

A multiagent session in Claude Managed Agents (beta) makes both unnecessary. Each subagent runs in a thread, an isolated event stream, and that thread draws its model, system prompt, tools, MCP servers and skills from the subagent's own agent config. The parts helper's instructions and tools are set once, when that agent is created, and can differ from the coordinator's.

Threads also persist. When the coordinator sends a follow-up such as "same frame, different wheels" to the subagent it called earlier, that subagent retains its prior turns, including the compatibility findings it already made.